**Q: I'm new to the Anthropic Terraform provider. For a plain text instruction in a deployment's first user message, I assume I write `text = "Compile the orders"` straight into the content list entry?**

Not quite: there is one more level. In the `anthropic_beta_deployment` resource, `initial_events.user_message.content.text` is an object, and the words go in a string attribute inside it that is also called `text`. The result is the doubled form `text = { text = "..." }`. The outer `text` identifies the kind of content block, alongside `image` and `document`, while the inner one holds the text content. The resource's example usage writes it this way:

```terraform
initial_events = [
  {
    user_message = {
      content = [
        {
          text = { text = "Compile yesterday's orders into report.md." }
        },
      ]
    }
  },
]
```